A container port is handing Claude Enterprise administration to a new IT manager. The outgoing developer has been taking screenshots of admin screens for a handover pack, and would rather generate a snapshot that can be rerun.

The scope for this is `read:compliance_org_data` on an Enterprise Admin API key, and the Compliance API must be on for it to work. Through the Compliance API it reads organization metadata (names, types, roles, and groups), effective settings, and security posture. It also opens every Plugins API `GET` endpoint and every Connectors API `GET` endpoint (in beta), so the snapshot can list plugins and connectors with no further scopes.

One detail needs more access. To read who made a Security posture attestation, where the endpoint returns it for the organization, the key needs `read:compliance_user_data` alongside this scope, or else `read:org_audit`.